Following an old blog post, a hobbyist game developer named Felix typed `#` and a note about his project's build command into Claude Code, expecting the note to be saved for later. The shortcut did not work the way the post described.

The post was out of date. Claude Code 2.0.70, released December 15, 2025, removed the # shortcut for quick memory entry. The replacement given with that release was to tell Claude to edit your CLAUDE.md instead, CLAUDE.md being the file that holds such memory notes. Felix writes an ordinary request in the prompt:

```
Add a note to my CLAUDE.md that this project builds with make release.
```

Any note he would have entered with `#` can be phrased as a request like this one.